Activating an Amazon S3 bucket as customer-owned storage (External Storage, for the Enterprise Frontier Safeguards beta) makes Anthropic run checks on it, and the Admin API tells you which ones didn't pass. Each problem arrives as an object holding `check`, `role`, and `message`, and the objects are listed in `error.details.failed_checks`. You correct them all and repeat the activate call, except that `already_registered` follows its own procedure. You can recognize this kind of failure by its 400 status and an `error.details.error_code` of `storage_verification_failed`.